**Code review: an MCP allowlist change for self-hosted Claude Managed Agents**

A teammate proposes the following settings edit so that agents can use two Model Context Protocol (MCP) servers, which supply tools for other systems. The first, `mcp.example.com`, is public and shares its host with other services. The second, `mcp.internal.example.com`, resolves into `10.0.0.0/8`.

```yaml
mcp:
  allowed_hostnames:
    - example.com
    - mcp.internal.example.com:443
  private_hostnames:
    - mcp.internal.example.com:443
```

**Comment 1: `example.com` won't match.** An allowlist entry covers only the exact hostname and none of its subdomains. Write `mcp.example.com`.

**Comment 2: restrict the public host to a port.** Other services run there. With a bare hostname, anyone able to save an agent could target any port on it, so use `mcp.example.com:443`.

**Comment 3: remove the port from `private_hostnames`.** That list takes the hostname without a port.

**Comment 4: confirm who owns the DNS records.** Mark `mcp.internal.example.com` as private only if our team controls its records. Whoever does control them can point the server at other private addresses in the network.

**Comment 5: merge with the existing section.** If the settings file has an `mcp` section already, these lines belong inside it.

The revised version:

```yaml
mcp:
  allowed_hostnames:
    - mcp.example.com:443
    - mcp.internal.example.com:443
  private_hostnames:
    - mcp.internal.example.com
```

Apply the change before saving any agent that uses these servers. Both agent URLs need HTTPS, since neither host is a loopback address.